Writing an alert router, Kwame wants each failed security sensor install in Claude's virtual machine to reach the right team with the affected user attached. His first draft ignores any reason string that isn't on his list.

Each Claude Desktop EDR (endpoint detection and response) install record carries user attribution identity. The `lam_vm_edr_extension_install_failed` event adds two attributes suited to routing. `edr_outcome_kind` says how the run ended: `switched_off`, `refused_host`, `refused_guest`, `script_failed` or `unknown`. `edr_outcome_reason` says why, within that kind, and is absent when Anthropic switched the integration off for every vendor.

Kwame's router therefore has to tolerate a missing reason. It also shouldn't ignore unfamiliar strings: reason values can grow as Claude Desktop changes, and a value it doesn't recognize should be treated as a failed install.